**Memo to a New Quality Analyst: Auditing Our Claude Ticket Router**

Welcome to the support quality group. Claude reads each incoming ticket and assigns it a category, and your role is to check that work against success criteria agreed with the support team. Four checks will be yours.

First come two fixed sets of test tickets. The standardized set is rerun periodically to measure classification consistency, meaning whether similar tickets get the same classification over time. We aim for a consistency rate of 95 percent or higher. The edge-case set holds unusual or complex tickets, and routing accuracy on it should be at least 80 percent.

Second, break accuracy down by customer population. For multilingual handling, compare accuracy across languages: non-primary languages should drop no more than 5–10 percent. For bias mitigation, audit routing decisions regularly and look for accuracy that stays within 2–3 percent across all customer groups. The language comparison and the demographic audit are separate criteria with separate limits, so report them separately.

Third, organize the explainability ratings. Human raters read the explanations that Claude gives for its routing decisions and score their quality and relevance on a scale, for example 1–5. The goal is an average of 4 or higher.

Fourth, follow customer satisfaction (CSAT) scores, which are often collected through surveys after an interaction. They reflect how happy customers are with the support process overall, and effective routing is one contributor to them. Our aim is 90 percent or higher; top performers often achieve at least 95 percent.